Routine tasks and latency-sensitive ones can run at `medium` or `low` effort on Claude Fable 5.1, provided evals show no loss of quality. Agentic and coding work where capability matters most can go to `xhigh` or `max`. Between them lies `high`, the default among the five levels and the recommended first choice. At that level or above, thinking plus response text must fit under one hard cap on output, so set that cap, `max_tokens`, to a large value.